# Design Note: Building an MCP Server Marketplace on the MCP Registry

**Context.** We are designing a marketplace for Model Context Protocol (MCP) servers. In MCP Registry terms, a marketplace is a downstream aggregator, and aggregators are the consumers for which the official MCP Registry is primarily intended. The registry is in preview, so our design has to allow for breaking changes or data resets before general availability.

**Decision 1: Pull on a schedule.** Aggregators are expected to use the MCP Registry API to pull new metadata on a regular but infrequent basis. Once per hour is the example cadence, and we will adopt it for our sync job.

**Decision 2: Add our own judgment.** The metadata that the MCP Registry hosts is deliberately unopinionated. Curation and additional metadata, such as community ratings, are things that downstream aggregators can provide. Our marketplace will offer both on top of the pulled metadata.

**Decision 3: Implement the registry's OpenAPI spec.** Alongside its public REST API, the MCP Registry defines an OpenAPI spec that other MCP registries can implement to give MCP host applications a standardized interface. Many downstream aggregators are expected to implement it, and private MCP registries can do so too in order to benefit from existing host application support. Our API will conform to it.

**Why the third decision matters.** Host applications are not meant to consume the official MCP Registry directly. They should consume other MCP registries, downstream marketplaces included, through a REST API that conforms to the official OpenAPI spec. Metadata therefore flows from the official registry to our marketplace and then to host applications.